Before writing any code for a farm equipment support bot, an engineer wants to confirm from her terminal that her temporary AWS credentials can reach Claude.

A signed cURL request to Claude in Amazon Bedrock (`bedrock-mantle`) does this with no SDK. The `--aws-sigv4` option makes cURL sign the request, `-u` supplies the access key and secret, and the `x-amz-security-token` header carries the session token.

```bash
curl https://bedrock-mantle.us-east-1.api.aws/anthropic/v1/messages \
  --aws-sigv4 "aws:amz:us-east-1:bedrock-mantle" \
  -u "$AWS_ACCESS_KEY_ID:$AWS_SECRET_ACCESS_KEY" \
  -H "x-amz-security-token: $AWS_SESSION_TOKEN" \
  -H "content-type: application/json" \
  -H "anthropic-version: 2026-10-21" \
  -d '{
    "model": "anthropic.claude-opus-5-5",
    "max_tokens": 1024,
    "messages": [
      {"role": "user", "content": "Hello, Claude"}
    ]
  }'
```

The region `us-east-1` appears in both the hostname and the signing string. Two further headers set `content-type: application/json` and `anthropic-version: 2026-10-21`, and the JSON body holds `model`, `max_tokens` and `messages`.